**Continue or restart a refused turn on a fallback model**

After a refusal in the beta Claude Messages API, a developer may want the fallback model to build on what was already produced, or to begin the turn from scratch. Building on it means putting every complete block from the refused turn at the end of `messages`. Beginning over means including none of them. This choice applies when redeeming the refusal resumption token of type `available_on_other_model`, an opaque value that lets a permitted fallback target of the refusing model take over and that lapses five minutes after the refusal.